**Filtering `agent.query` spans in Claude Enterprise**

`agent.query` spans, one root span per user turn, are the starting point for reconstructing a Claude for M365 session in a Claude Enterprise deployment with a custom OpenTelemetry collector. The steps are:

1. Filter the spans by `user.email` or `user.account_uuid`, together with `session.id`.
2. Order the results by timestamp.
3. For each turn, read `user.message` and `document.url`.

The result is the sequence of prompts that one user sent in one session of Claude for Excel, PowerPoint, Word, or Outlook, with the document URL for each turn.